A risk manager whose company scores every exposure with numbers receives a legal write-up that rates risks as Low, Medium or High with a reason for each. She asks whether Claude can produce a numeric model instead.

That falls outside the feature-risk-assessment skill in Anthropic's product-legal plugin, from the claude-for-legal repository. The skill is qualitative and does not do quantitative risk modeling. Its template asks how likely a risk is and how bad it would be, each rated Low, Medium or High and supported by a stated reason. For companies like hers, the skill is explicit: if the company has a formal risk framework with numbers, use that framework. Her numeric scores should therefore come from the company's own framework, while this skill's assessment stays qualitative.